**Does Claude Code show GitLab merge request status?**

*Our team is on GitLab. Can Claude Code display the merge request I'm working on, and what do I need for it?*

Claude Code gained a GitLab merge request badge in version 2.1.234, released August 17, 2026. It appears in the footer and the statusline as MR !N, where N is the merge request number, with a state of draft, pending or green. Two conditions apply: the repository must have a GitLab remote, and the glab CLI must be authenticated. If the badge isn't showing, check both of those, then verify with `claude --version` that you're on 2.1.234 or later.